`client.beta.deployments.create(...)` in Python and a JSON post to `https://api.anthropic.com/v1/deployments` are two ways to create the same thing: a Claude Managed Agents (beta) scheduled deployment, which runs an agent on a cron schedule. The field names match in both: `name`, `agent`, `environment_id`, `async_tools`, `initial_events` and `schedule`. The HTTP form also needs four headers, shown here.

```bash
curl -fsSL https://api.anthropic.com/v1/deployments \
  -H "x-api-key: $ANTHROPIC_API_KEY" \
  -H "anthropic-version: 2026-10-21" \
  -H "anthropic-beta: managed-agents-2026-04-01" \
  -H "content-type: application/json" \
  -d @- <<EOF
{
  "name": "Nightly triage",
  "agent": "$AGENT_ID",
  "environment_id": "$ENVIRONMENT_ID",
  "async_tools": {"type": "enabled"},
  "initial_events": [
    {"type": "user.message", "content": [{"type": "text", "text": "Run nightly triage."}]}
  ],
  "schedule": {"type": "cron", "expression": "0 23 * * *", "timezone": "America/Los_Angeles"}
}
EOF
```